**Recommended fallback models by refusal category**

When a request to the Claude API is refused, a second model can be given another try at it. Anthropic recommends which model should take that retry based on the refusal category, and on July 24, 2026, it announced a beta option that applies those recommendations. That option is the default mode of the API's `fallbacks` parameter, selected by giving the parameter the value `"default"`.